**Exposing a region or tenant argument to MCP intermediaries**

Suppose an intermediary has to route event subscriptions by tenant or region and should not need to parse request bodies to do it. An MCP server implementing the Events extension proposal (SEP-3415, created 2026-10-05) can optionally mark the relevant property in the event type's `inputSchema` so that its value travels in a header. Anything exposed this way can be seen by network intermediaries, so an argument that may contain sensitive data, like a sender-address filter, SHOULD NOT be marked. The marker is `x-mcp-header`, borrowed from Streamable HTTP's tool parameter rules.